Whether an organization must apply before using a 5.2 model depends on which one it wants. On the Claude API, no application or approval is involved for Claude Fable 5.2. The other model is gated: the organization first needs verification, which it seeks by applying to the Anthropic verification program that matches its use case (the Cyber Verification Program is one) or by contacting its Anthropic account team. The model behind that verification requirement is Claude Mythos 5.2.